What exactly happens in a single pass of tuning? A junior engineer who inherited a school's lunch-menu planner, built on the Claude API, has an eval (scored test cases) and a list of ideas, but no routine for trying them.

Eval hill-climbing, reached through the `/claude-api hillclimb` command, supplies the routine. One round has four parts:

1. Run the eval.
2. Read the failures.
3. Change something in the codebase.
4. Run the eval again.

The engineer might see several menus ignoring the weekly variety rule, edit the app to address it, and re-run to learn whether the score responded. The eval itself stays fixed throughout.

Rounds repeat until one of two things happens: the score stops moving, or the budget runs out. Within those limits, the number of rounds and the moment to stop are the engineer's decision.